**Q: I wrapped `call_tool` in try/except, so I've caught every MCP tool failure, right?**

An `except` block covers only one of the two ways a tool call fails in the Python MCP (Model Context Protocol) SDK. When the tool itself fails, `call_tool` returns a result with `is_error` set, so you have to read that flag. When the call doesn't go through, for example because the server rejects it or the connection closes, `call_tool` raises an `MCPError`.

The Python MCP client tutorial (SDK 2.4.0 or higher) sends both kinds to Claude as a failed tool result, meaning a Messages API `tool_result` block marked as an error, so that Claude gets a chance to correct the call and retry. Separately, a result that doesn't match the tool's output schema raises a different error, which ends the query.